# Troubleshooting: output is still incomplete with auto-resume on

**Applies to:** the Anthropic TypeScript SDK with the beta `betaAutoResumeMiddleware`, which resumes a turn that stopped at `max_tokens`, the server timeout or `pause_turn` and returns the combined output as one response.

**A message thread does not resume, or a tool runner ignores the limits.**
Check how the middleware was registered. Both symptoms appear when it is wrapped in another middleware. Put it straight into the client's `middleware` list:

```ts
import Anthropic, { betaAutoResumeMiddleware } from '@anthropic-ai/sdk';

const client = new Anthropic({ middleware: [betaAutoResumeMiddleware({ maxResumes: 3 })] });
```

**Some requests are never resumed.**
Batches, `countTokens()` and requests that set `thread` are excluded. The middleware does not add the `resumption-2026-10-08` beta to them either. Pass that beta in `betas` yourself if one of them needs it.

**The end of the reply is missing from `content`.**
A turn cannot always be resumed; a `max_tokens` value that is too small is one cause. In that case the block that was cut off is found in `incomplete_content`, and `content` does not hold it. Read both fields when you need to know what arrived.

**The call throws although the first request succeeded.**
Resuming sends further requests. If one of them fails, the original call throws that request's error, so wrap the call in your usual error handling.

**`parsed_output` is `null`.**
With structured outputs, `parse()` and a stream's `finalMessage()` both report `parsed_output` as `null` when resuming has stopped and the answer is still cut off. The exception is a reply in which a complete text block came before the cut-off one. Test for `null` before reading fields from the parsed value.